Requiring human sign-off before Claude buys something, sends a message or accepts terms in a browser can't be done by gating a dedicated action, because these steps are plain clicks and keystrokes. In the beta browser toolset of the Claude Python and TypeScript SDKs, a `confirm` callable that asks only about `javascript_exec` and `file_upload` approves them silently. The fix is to make `confirm` also prompt for everyday members such as `left_click` and `type`.